A product lead at a small analytics startup finds a Model Context Protocol (MCP) extension that does what her customers ask for. It is past the prototype phase but not finalized, and she cannot tell whether building on it is encouraged.

Its specification sits at `specification/beta/<name>`, so it is a Beta extension. SEP-3392 (Extension Lifecycle, created 2026-09-25) describes Beta as the stage at which the Core Maintainers are willing to have implementers try an extension. The goal is real usage: implementers learn what needs to change, and the design iterates. Her team is welcome to use it, knowing that breaking changes remain allowed, are expected to be rare and are documented. Her roadmap should cover three possible exits. The extension may advance to Stable, be promoted to Core (the core MCP specification), or be archived.